A 20% lower rate on input, output and cache writes, plus a 60% lower rate on prompt cache hits, separates two groups of Claude Opus models. The costlier group is Claude Opus 4.5, 4.6, 4.7, 4.8 and 5, at $5 input, $25 output, $6.25 for 5-minute cache writes, $10 for 1-hour cache writes and $0.50 for cache hits per million tokens. The matching figures of $4, $20, $5, $8 and $0.20 belong to Claude Opus 5.5 and Claude Opus 5.6.